Amara, a junior developer at an engineering firm, has been asked to organise colleagues into named sets of contacts in Zoom. She has found the `/groups` calls and is ready to use them, but a teammate suggests she may be looking at the wrong family.

In the Zoom Users API, contact groups have their own tag and paths, separate from the `/groups` endpoints. The Zoom plugin's reference in Anthropic's knowledge-work-plugins repository lists eight operations under `/contacts/groups`:

```
GET, POST           /contacts/groups
GET, PATCH, DELETE  /contacts/groups/{groupId}
GET, POST, DELETE   /contacts/groups/{groupId}/members
```

GET on the first path lists contact groups and POST creates one. The second path gets, updates or deletes a contact group. The third lists, adds or removes members, and its DELETE has no member ID in the path, unlike `/groups/{groupId}/members/{memberId}`. Amara would start with POST `/contacts/groups`.